Thousands of autonomous agents were working 24/7 on an internal platform at Balyasny Asset Management as of September 17, 2026, after six months of development, according to Chief AI Officer Charlie Flanagan. The platform's purpose is to deploy agents securely into approved enterprise workflows, restricting each one to the tools and systems its work requires. The firm calls it BAMAgent.